The Resolume Wire MCP Server is a plugin listed in the Claude marketplace on claude.com. Its stated function is to let users control Resolume Wire using natural language, and the marketplace entry carries the tagline "Control Resolume Wire using natural language." The listing describes the plugin as the official Resolume MCP server and offers an "Add to Claude" link.